Structured outputs is a Claude Platform feature that makes Claude's response follow a JSON schema. The developer writes the schema and sends it along with the request, and the response then conforms to it. A typical use is pulling fields out of free text: a schema describing an invoice number, a date and a total yields JSON with those fields. The feature has stable status on the Claude API and works on supported models such as `claude-opus-5-6`.